**When asking Claude for JSON is not enough**

A system prompt can describe an output format, but such an instruction does not guarantee how Claude's response starts, so code has to check the text. A pipeline that loads each reply into fixed fields needs something firmer: JSON that is validated against a schema and guaranteed. In the Claude Messages API, that comes from structured outputs. They can also hold a value to the options in an `enum`, with capitalization as the exception on Claude 5.5 and earlier models.